Telling Claude that extracted data should include a list of strings holding an article's topics takes one line of prompt text:

```
"topics": List[str] # List of topics mentioned in the article
```

The pattern is name, then type, then a descriptive comment, and it repeats for every desired field, as in `"title": str # title of the article`. This is how the Claude Academy course "Claude with Amazon Bedrock" writes out the structure in prompts for the flexible `to_json` tool, whose own schema accepts any object.